The on-call cheat sheet at a laundry-pickup startup has a single line for blocked security sign-offs: "refresh, then escalate." Its author wonders whether one rule is enough.

One rule does not cover the Security posture page in claude.ai, where two refusals concern an attestation's comment and each has its own opening move:

- For "This control's attestation has a comment that this page no longer shows for your organization," contact the Anthropic account team. Don't repeat the save or ask a colleague to repeat it.
- For "This attestation may have a comment that couldn't be loaded," reload the page and try again.

One more line belongs on the sheet for both cases: do not begin by clearing the attestation. Clearing deletes the comment, even an unseen one, and that loss is permanent.